**Q: Can I paste the site list from my Messages API web tool straight into a Claude managed agent, or does it need translating?**

The field names need no translation: Managed Agents uses `allowed_domains` and `blocked_domains`, just as the Messages API does. What moves is their location, from the tool in the request to the `web_search` and `web_fetch` entries of the agent toolset.

Check the contents before pasting. Count the entries, because Managed Agents allows at most 64 per list. Look for non-ASCII characters, because the domains must be ASCII. On the `web_fetch` list, remove any path from the entries. A list that meets these three rules fits the Managed Agents format. The feature is in Beta there, so send the `managed-agents-2026-04-01` header.